Creating SDK list objects in the Zoom Meeting SDK is the job of the factory returned by `GetListFactory()`, namely `IListFactory`. Configuring how a meeting behaves goes through `GetMeetingConfiguration()` to `IMeetingConfiguration`, and reminders and notifications go through `GetMeetingReminderController()` to `IMeetingReminderController`. Checking E2E (end-to-end) encryption status requires `GetInMeetingEncryptionController()`, with "In" after "Get", which returns `IMeetingEncryptionController`. All four are cross-platform, as listed by the singleton hierarchy guide in the Zoom plugin of anthropics/knowledge-work-plugins.